**Q: I want to chart failed Claude API calls by cause, such as rate limits versus everything else. Does the trace record the reason? And what if a stream dies halfway with no error response?**

The reason is in `error.type`, a string attribute on the OpenTelemetry span for a failed request. It holds the request's Claude API error type, for example `rate_limit_error`, so grouping failed request spans by `error.type` gives you the chart.

When a failure in the API ends the request or its stream without an error response, the API span (the one that the Claude API emits) sets `error.type` to `api_error`. Request spans from the Anthropic SDK can also have other values besides the API's error types, so let the chart accept values that aren't on your list.